**Continuing a paused batch result with Resumable Messages on**

My Message Batches requests use Claude API server tools and enable Resumable Messages. One result came back with `pause_turn`. Is re-sending the content enough?

**Answer:** With Resumable Messages enabled, there is one more piece to send. The feature is in beta, and for a request that enables it, you continue the `pause_turn` result in a later batch, sending the result's resumption token along with the paused content.

A `pause_turn` stop reason means the server-side tool loop stopped before the turn finished; in a batch this happens when the loop reaches its per-turn iteration limit. Keep both the token and the returned content from the paused result so the later batch can include them.